**Troubleshooting: uploads refused in a TypeScript browser agent**

These entries concern `file_upload` in the beta browser toolset of Anthropic's TypeScript SDK. `MyBrowser` is your driver class, `backend` the browser it operates, and `urlPolicy` your check on `navigate` URLs.

**Every upload is refused.** The member is off by default, and without a `filePolicy` the SDK rejects any upload that gives a path or a document ID. Confirm that the driver implements `file_upload`, then enable it, supply the `confirm` callable it requires, and pass a policy with a single upload directory holding only the task's files:

```typescript
import { BetaNodeFilePolicy } from "@anthropic-ai/sdk/helpers/beta/toolsets/node";

const browser = new MyBrowser(backend, {
  configs: { file_upload: { enabled: true } },
  confirm: makeConfirm(),
  urlPolicy,
  filePolicy: new BetaNodeFilePolicy({
    uploadRoots: ["/task/uploads"],
    downloadDir: "/task/downloads",
    exposeDownloadPaths: false
  })
});
```

Here `makeConfirm()` is your own function. It builds the callable that returns `true` to run a call or `false` to refuse it.

**One file under `/task/uploads` is refused.** Check whether it is a symlink. The SDK resolves each upload path, follows links, and refuses a result that lands outside the upload roots.

**The policy raises a configuration error.** Compare `downloadDir` with `uploadRoots`. The error appears when the download directory equals a root, sits inside one (`/task/uploads/new`), or contains one (`/task`). A configuration that passes is not proof of separation, since the check can miss a symlink. Make sure no link merges the two directories or nests one in the other.

**The browser moved to another machine.** `BetaNodeFilePolicy` inspects paths on the filesystem of the process running the SDK. It protects a browser only when the browser shares that filesystem, so it does not protect a remote browser.